**Startup model checks and the pin update prompt on Agent Platform**

Startup model checks are Claude Code's test, at launch on Google Cloud's Agent Platform (formerly Vertex AI), that the project can use the models Claude Code plans to run. When an older model version is pinned and the project can invoke the newer version, Claude Code prompts the user to update the pin. Accepting makes Claude Code write the new model ID to the user settings file and restart. Certain pins are exempt from the prompt, including one in the `env` block of managed settings.